To show her department head that she had completed her professional development, a nursing instructor named Elin planned to take a screenshot of her quiz result and paste it into an email. She suspected that a cropped image would not be very convincing, since anyone could edit one.

Claude Academy offers something better suited to the job. The completion badge for Teaching AI Fluency can be viewed in the learner's account and shared through a verifiable link. Elin can send that link to her department head in place of the screenshot.

One condition applies: the badge is added to the account once the final quiz is passed. For Teaching AI Fluency, that means scoring 80% or higher on the 12-question quiz. After passing, Elin goes to her account, views the badge there, and shares its verifiable link.